**Permission relay in Claude Code channels**

Permission relay is an opt-in feature of two-way channels in Claude Code. A channel is an MCP server that pushes events into a session, and a two-way channel also carries messages back out. When Claude calls a tool that needs approval, the terminal dialog opens and the session waits. With relay, the channel receives that prompt in parallel and forwards it to another device, such as a phone. Both prompts stay live. Claude Code applies the first answer to arrive and closes the other. Channels are in research preview, and Team and Enterprise organizations must explicitly enable them.